An application container in Kubernetes needs a path to the Idira Secure Workload Access (SWA) Agent before its token provider, the function that fetches a JWT-SVID identity token for the Anthropic SDK, can work. Define a `hostPath` volume for `/tmp/swa-agent/public` and mount it at that identical location in the container. Keep other processes away from the socket inside, as any of them that obtains the token could act as your workload on the Claude API. Then tell the SPIFFE client library where to connect:

```bash
export SPIFFE_ENDPOINT_SOCKET="unix:///tmp/swa-agent/public/api.sock"
```